Twelve tough sample cases sit in a spreadsheet that a tournament organizer's developer uses to grade a fixture-scheduling agent. A Claude Opus model misses three of them, and the developer's instinct is to jump straight to Claude Fable 5.2.

One step comes first. The latest Claude Opus model is the starting point for most workloads, and Claude Fable 5.2 is the move when evals on a Claude Opus model at higher effort still don't meet your requirements. The spreadsheet is the eval here, so the developer should rerun it on the latest Claude Opus model at higher effort and count the misses again.

If the results now pass, the agent can stay on Claude Opus. If they still fall short, Claude Fable 5.2 (`claude-fable-5-2` on the Claude API) fits, since it is built for demanding reasoning and long-horizon agentic work.